**Q: I interrupted Claude right after sending a badly worded prompt in Claude Code. What's the quickest way to redo it?**

Press the Up arrow. Claude Code 2.1.73 (March 11, 2026) improved what that key does right after you interrupt Claude: it restores the interrupted prompt and rewinds the conversation, both in one step. With the prompt back, you can fix the wording and send it again.

Keep the second effect in mind. In this situation the Up arrow does more than recall text, because the conversation is rewound as well. The behavior applies after an interruption, and it requires version 2.1.73 or later.